**What's the way to audit who holds admin access once we've delegated it through custom roles?**

In a Claude Enterprise organization, use two pages together. Organization settings > Roles shows the admin permissions each custom role grants. Organization settings > Groups shows which groups are assigned to each role and who belongs to them. Reading from role to group to members gives you everyone holding a given delegated permission.

To check one person, work in the other direction: look up their groups on Organization settings > Members, then the roles those groups are assigned to. Members on built-in roles such as Admin or Owner get their access from that role directly, not through groups.